`create` on `client.beta.deployments` in the Python SDK registers a Claude Managed Agents (beta) scheduled deployment from keyword arguments. `agent` and `environment_id` take the IDs of existing objects, `initial_events` holds the event that starts each run, and `schedule` sets the cron timing. A text starting event has type `user.message` and a `content` list of text blocks.

```python
deployment = client.beta.deployments.create(
    name="Weekly compliance scan",
    agent=agent.id,
    environment_id=environment.id,
    async_tools={"type": "enabled"},
    initial_events=[
        {
            "type": "user.message",
            "content": [{"type": "text", "text": "Run the weekly compliance scan."}],
        },
    ],
    schedule={
        "type": "cron",
        "expression": "0 20 * * 5",
        "timezone": "America/New_York",
    },
)
```